**My tutoring bot on Claude Fable 5.2 rarely corrects itself in follow-ups. The prompt was copied from our Claude Opus 5.5 setup. Related?**

Check for the two chat-prompt sentences offered in the Prompting Claude Opus 5.5 guide, which tell the model to treat an earlier answer as done and to concentrate its thinking on the new message. In Anthropic's testing at `high` effort, those sentences cut Claude Fable 5.2's thinking on follow-up questions and made it far less likely to flag mistakes in its previous answers.

If you want the bot to keep re-examining what it said earlier, leave them out. For products where that matters less, first test whether Claude Fable 5.2 still points out its own mistakes, then decide whether to adopt them.